Every thirty seconds, a scheduled job at a wedding-venue booking service asks Claude Managed Agents whether any of its vendor-comparison sessions has changed. Most of those requests come back with nothing new, and the developer would rather not keep a streaming connection open for each couple either.

Managed Agents webhooks reverse the flow. When a Managed Agents resource such as a session changes state, Anthropic sends a POST request to an HTTPS endpoint that the service hosts. This is the alternative to both polling and holding an SSE (server-sent events) stream.

The developer registers the endpoint in the Console under Manage -> Webhooks and subscribes to event types such as `session.status_idled`. Each delivery is HMAC-signed and is checked with `client.beta.webhooks.unwrap()`. It carries only the event type and resource IDs, so the handler then fetches the session once to read its current state.